**CLAUDE.md rules for designing helper APIs**

CLAUDE.md, the contributor guide of the Anthropic Python SDK, gives three rules for the public shape of helpers. "One way to do each thing" means not adding a second public function or parameter that does what an existing one already does. "Take the object, not its id" applies when the caller already holds the needed data as an object, because accepting only the id forces the helper to fetch the same thing again. The third rule is to settle parameter names before a helper ships, since keyword names are part of the public contract.